**Name conflict, but no plugin ID to look up**

*Resent my failed create to the Plugins API on Claude Platform. Response: `409 plugin_name_taken`, and `details.plugin_id` is absent. Can I assume it's mine and carry on?*

No. After a resent Create a plugin request, you may continue with an existing plugin only when the response names it in `details.plugin_id`, the plugin is yours, and its `created_at` is not earlier than your first attempt, allowing for clock differences. Without the ID, you fall outside that path. The same is true when the ID is present but the plugin is not yours or predates your first attempt. In all three situations, do not go on with that plugin. Handle the response by the general guidance for `plugin_name_taken` among the Plugins API error responses.